# Review Checklist: Where Access to a Claude Artifact Can Spread

Four behaviors let a shared Claude artifact reach further than its list of people suggests.

**Forwarded invitations.** Email invitations (beta on Pro, Max, Ultra, Team and Enterprise) are each accepted by one person only, unlike "Anyone with the link." That person isn't necessarily the addressee: whoever has the link in the email, including someone it's forwarded to, can accept with their own Claude account. If the organization only allows invitations within its parent organization, acceptance is limited to people in that parent organization.

**Editors who invite.** The owner can send invitations, and on Team and Enterprise plans so can anyone able to edit the artifact, even an editor invited from outside the organization. The owner gets a notification when someone else invites a person or changes an invited person's access.

**Uploads through a link.** Contributor is the Team and Enterprise access level for changing an artifact's shared data. When an artifact lets Contributors upload files and is shared with "Anyone with the link," almost anyone signed in to the organization with that link can upload, Viewers and Commenters included. People outside the organization can't upload as Contributors or open Contributors' files.

**Copies in other organizations.** On Enterprise (beta), a colleague invited from another organization under the same parent can duplicate most artifacts into their own organization, whatever their access level. Revoking access doesn't remove the duplicate. Such colleagues otherwise count as outside invitees, including toward the 50-person limit per artifact.